**Terminal statuses: `completed`, `failed`, `cancelled`**

`completed`, `failed`, and `cancelled` are the terminal statuses in MCP Tasks, the Model Context Protocol extension that lets a server return a durable task handle instead of blocking on a slow request. Terminal means final: once a task reaches any of these three, its state does not change. The extension's other two statuses, `working` and `input_required`, are not terminal.